The file `pdf/forms.md` directs PDF form filling in Anthropic's example Agent Skill for Claude Platform, and its commands are run from that file's own directory. The first command checks whether the PDF has fillable form fields, and the result sends Claude to either the "Fillable fields" or the "Non-fillable fields" instructions. The second command applies only when fillable fields exist, and its relative path refers to `pdf/extract_fields.py`.

```bash
python scripts/check_fillable_fields <file.pdf>
python ./extract_fields.py <input.pdf> <fields.json>
```